# Side by side: MCP credentials and environment-variable credentials in Managed Agents vaults

A vault is the Claude Managed Agents resource that stores credentials. It serves two kinds of external service, and the choice depends on how the agent reaches the service.

| | MCP server | Non-MCP service |
|---|---|---|
| Typical use | A server listed in the agent's `mcp_servers` | A CLI, an SDK or a direct API call |
| Where the secret is kept | A vault credential | A vault credential of kind `environment_variable` |
| Notable behavior | OAuth tokens are refreshed by Anthropic | The value is substituted at egress |

**MCP servers.** The agent declares each server with three fields, `{type, name, url}`. There is no place for a token in that entry. The credential is created separately through `client.beta.vaults.credentials.create`, and a session gains access by listing the vault in `vault_ids`. For OAuth, the stored refresh token lets Anthropic obtain fresh tokens automatically, so the application needs no renewal job.

**Everything else.** When the agent runs a command-line tool or calls an API from code in the sandbox, an `environment_variable` credential supplies the secret. Code inside the sandbox sees a placeholder, and the true value is inserted only as traffic leaves. This holds unless a service returns the secret in what it sends back, in which case the sandbox does see it.

**One check before the first run.** Every MCP server the task depends on needs a vault credential. A session that is missing one finds out mid-run and tends to give up, so confirm the pairing before creating the session.